# Pre-merge checklist: structured outputs in the Claude Java SDK

Run through these items before merging Java code that asks Claude for schema-shaped JSON. The checklist refers to this request for Claude Opus 5.6:

```java
static class BookList {
    public List<String> books;
}

void main() {
    StructuredMessageCreateParams<BookList> createParams = MessageCreateParams.builder()
        .model(Model.CLAUDE_OPUS_5_6)
        .maxTokens(2048)
        .outputConfig(BookList.class)
        .addUserMessage("List some famous late twentieth century novels.")
        .build();
}
```

- [ ] **The params variable has the structured type.** Once `outputConfig` receives `BookList.class`, `build()` produces a `StructuredMessageCreateParams<BookList>`. No schema is written by hand, since the SDK generates one from the class to fit the JSON Schema subset that structured outputs support.
- [ ] **Each schema class is top-level or `static` nested.** Responses are turned into instances by Jackson Databind (`com.fasterxml.jackson.databind`), which has no way to instantiate a non-static inner class.
- [ ] **Generic collections live in fields.** Java preserves generic type information for fields in class metadata and erases it elsewhere. A `List<Book>` declared as the field `BookList.books` gives the SDK enough to derive a schema; a local variable of type `List<Book>` does not.
- [ ] **Streamed replies go through the typed conversion.** After a `MessageAccumulator` has gathered the stream, calling `MessageAccumulator.message(Class<T>)` with `BookList.class` converts the accumulated `Message` into a `StructuredMessage`, which deserializes the JSON into `BookList` automatically.
- [ ] **Error handlers have been read for what they log.** When a JSON response can't be converted to the class, the error message embeds that response to help with diagnosis. If responses might hold sensitive information, either keep the message out of the logs or redact those details first.